Priya runs the platform team at a logistics company. Her group already collects traces from its own services with OpenTelemetry, and she wants the company's Claude API activity sent to a place her team controls.

The Claude API has a set of beta Telemetry Destinations endpoints for this. A telemetry destination is an OpenTelemetry destination registered for an organization, and the API exports spans, the individual records that make up a trace, to it. Priya registers one with a POST request:

```
POST /v1/organizations/telemetry_destinations
```

The destination is registered for the organization, which is why the path begins with `/v1/organizations/`. The same family of endpoints lets her list, retrieve, update, delete and test it afterward.